`model.effort` on the `anthropic_beta_agent` data source of the Anthropic Terraform provider describes how hard Claude works on each inference call for a Managed Agents agent. It is one of `low`, `medium`, `high`, `xhigh` or `max`, and each level is exposed as a nested attribute. The field is always present: when no effort is supplied, it is resolved to the per-model default at save time.

```hcl
output "effort" {
  value = data.anthropic_beta_agent.example.model.effort
}
```